**Rewriting history slows the game down**

Kofi builds an interactive fiction app. When a player's inventory changes, his code goes back and rewrites the opening message to reflect it. After each rewrite the story stalls before continuing, and occasionally a request is refused outright.

Both symptoms match how the Claude API treats edits. Prompt caching reuses already processed content only while the start of the prompt is identical, so editing an earlier turn restarts the cache from that point. On recent models that support preserved thinking, the edit can also get the request rejected.

Kofi should leave past turns untouched and only add to the end of `messages`. In Python:

```python
history.append({"role": "user", "content": f"Inventory: {items}\n\n{player_move}"})
```

If he needs to give new instructions partway through, he can add them at the end as a mid-conversation system message.